**Exceptions to `multiagent_20261001` merging**

A `multiagent_20261001` update to a Claude Managed Agents (beta) agent merges into a stored block of the same type, with two exceptions. The first is `predefined_agents`, the list of agents held by `subagents` or `workflows`: any list that the update sends replaces the stored list. The second is a setting sent with a new `type`, for example `{"type": "disabled"}`. That setting replaces the stored one, and the fields it omits take their defaults.